A database-migration tool asks Claude to rewrite long stored procedures, and some attempts stop partway through. The developer had kept the output cap small to hold costs down, and is now writing glue code to stitch partial answers together. Logs for the broken attempts all show the same value: `stop_reason: max_tokens`.

On the Claude API, that stop reason points at the `max_tokens` output cap. The fix is to raise `max_tokens` to 64,000.

Two measurements support that number. In Anthropic's tests, only 7 of about 18,000 turns were longer than 64,000 tokens, so the cap left room for nearly every turn. Cost per solved task also did not rise, which addresses the worry that led to the small cap. These results are Anthropic-internal and directional, so the developer should track cost per successfully migrated procedure before and after the change.